# Troubleshooting entry: the MCP tunnel setup Job fails on Helm

**Applies to:** MCP tunnels on Claude Platform (research preview), installed with the Helm chart.

**Background.** The setup component is the part of the tunnel stack that authenticates to the Tunnels API. It does so by exchanging an OIDC JWT through your federation rule. Helm runs it as a pre-install hook Job; in Docker Compose it is the `setup` service.

**First action.** A failed Job stays in the cluster so that you can inspect it:

```bash
kubectl logs job/mcp-tunnel-setup -n mcp-tunnel
```

**If the exchange itself failed.** The failure modes match those of Workload Identity Federation: subject, audience, issuer, JWKS and lifetime. Audience has a trap specific to tunnels. The chart defaults to `api.anthropic.com`, without a scheme. A rule whose audience is `https://api.anthropic.com` does not match that default, so set `api.wif.audience` to the rule's value.

**If the exchange succeeded and the Tunnels API returned `403`.** Either the rule's scope is missing `workspace:manage_tunnels`, or the rule's service account does not belong to the workspace that holds the tunnel. Put the scope on the rule and make the service account a member of that workspace.

**Before retrying.** Hook resources are outside Helm's management, so the leftover Job has to be removed by hand. Uninstall the release and delete the Job:

```bash
helm uninstall mcp-tunnel -n mcp-tunnel
kubectl -n mcp-tunnel delete job mcp-tunnel-setup
```

Then install again with the corrected audience, scope or workspace membership.